**Someone told me Gong is the call-transcript tool that ships with Anthropic's product-management plugin. True?**

That's mistaken. The server included for meeting transcription is Fireflies. In the product-management plugin from the anthropics/knowledge-work-plugins repository, this category is written `~~meeting transcription`, a placeholder that stands for whatever transcription tool the user connects. Gong does appear for that category, which may explain the mix-up, but only as one of the other options, next to Dovetail and Otter.ai. So the split is one included MCP server, Fireflies, and three named alternatives that do not come included: Gong, Dovetail and Otter.ai.